**Replay is not a permanent fix for async results**

A replay on the Claude Messages API starts a new message thread (beta `message-threads-2026-08-12`) by sending the full conversation in a create request. It delivers the async tool result that a continue request failed to deliver, but the same failure can return. The new thread can expire like the old one. On some threads, moreover, each request that carries a later result returns the 404 `thread_not_found` error again.